Rafael has just rewritten a date-parsing function after Claude flagged it on his pull request. His habit is to push, wait for new comments, patch again and repeat, which litters the branch with commits named "fix the fix".

The comments came from Code Review, Anthropic's hosted pull request reviewer on Team and Enterprise plans, which posts findings but doesn't push fixes. To check his fix before pushing, Rafael can run Claude Code's `/code-review` command from his own terminal:

```
/code-review
```

The command runs its own review of his diff. Adding the `--fix` flag applies that review's findings to his working tree:

```
/code-review --fix
```

The flag acts on what the local review finds, not on the comments already posted on the pull request. When Rafael is satisfied with the result, he pushes.